**Pairing memory with compaction: the division of labor**

The memory tool and compaction cover different needs of a long-running agent on the Claude API, so running both is worth considering. Compaction, which summarizes older conversation context on the server, keeps the active context small and requires no client-side bookkeeping. Memory files, which Claude writes under `/memories` through operations your application executes, hold the information that must survive summarization. One feature manages the size of the context, and the other preserves what has to last.